A brewery's batch-tracking app handles two kinds of PDF: one-off malt analysis sheets and a standing equipment manual. The developer keeps mixing up which keys each needs when writing Python requests to Claude's Messages API.

Both go in a `document` content block, and only its `source` differs. A file sent inline as base64-encoded data takes three fields:

```python
{"type": "base64", "media_type": "application/pdf", "data": pdf_data}
```

A file uploaded earlier through the Files API takes two:

```python
{"type": "file", "file_id": file_upload.id}
```

Here `pdf_data` is the encoded string and `file_upload` is the object that `client.files.upload` returned. The inline form suits the one-off sheets, and the uploaded form suits the reused manual. Platform matters: Amazon Bedrock and Claude Models on Google Cloud (Google managed) accept base64 sources only, and `file_id` sources on Microsoft Foundry need a Hosted on Anthropic deployment.